**Q: Before I run `./agents/setup.sh` in the Sentry triage Managed Agents quickstart, what does it need and what does it create?**

The script provisions the Sentry triage quickstart in anthropics/claude-quickstarts and needs the `ant` CLI 2.0 or later, `jq` and `uv`. It first records your Sentry organization and project slugs in the ignored file `sentry-config.json`. It then runs this command:

```
ant apply --yes agents environments vaults
```

That creates the agent, the environment and the vault, and records their IDs in `claude-lock.json`. Last, when the vault has no credential for `https://mcp.sentry.dev/mcp`, Sentry's hosted MCP server, the script runs `oauth_setup.py`, which saves an OAuth grant to the vault for unattended runs.